One cloud credential for each developer, settings pushed by hand to every laptop, and separate tooling just to see what each developer spent: by Anthropic's account, these were the requirements for teams using Claude Code on Amazon Bedrock or Google Cloud in the period before its June 29, 2026 announcement. The product announced that day, against this background, was the Claude apps gateway.